**Q: Do I generate the `request_uri` myself, like a callback URL on my own domain? First time with Claude Platform OAuth.**

No, `auth.claude.com` gives it to you. Your back end first makes a pushed authorization request (PAR): it sends the authorization parameters to `https://auth.claude.com/v1/oauth/par`, authenticating as your OAuth app, and gets a `request_uri` back. You use that value in the browser redirect to the approval page at `https://auth.claude.com/oauth/authorize`.

Don't cache or reuse it. If the `request_uri` has expired or was already used, `auth.claude.com` shows an error page and doesn't redirect the browser, and you start again with a new pushed authorization request. PAR is required for Linked billing. Claude Platform OAuth is currently a Beta Service.